A law-practice software team is setting up safeguards for its internal Claude research tool. One developer suggests attaching the team's own encryption key for a week's trial and detaching it if anything breaks.

That trial isn't possible with Enterprise Frontier Safeguards (EFS), the beta offering on Claude Platform. Attaching a customer-managed key is permanent. It also turns off some features, and it can permanently enable Access Transparency, which records Anthropic personnel access to the data it covers. The team doesn't have to attach one at all: among the EFS setup choices of getting access, attaching a customer-managed key and using customer-owned storage, only the key is optional. They should review what changes with a key first, and have the Organization Admin attach it in the Claude Console only once they're sure.